A data engineer runs a pipeline that cleans product catalog entries with Claude. Her Okta server is already registered with Anthropic, and she wants to tie her Okta app to a service account and workspace.

In Workload Identity Federation (WIF), which exchanges an Okta JWT for a short-lived Claude API access token, a federation rule makes that link. An example rule for an Okta service app:

```json
{
  "name": "okta-pipeline",
  "issuer_id": "fdis_...",
  "match": {
    "subject_prefix": "0oa1b2c3d4e5f6g7h8i9",
    "audience": "https://api.anthropic.com"
  },
  "target": { "type": "service_account", "service_account_id": "svac_..." },
  "workspace_id": "wrkspc_...",
  "oauth_scope": "workspace:developer",
  "token_lifetime_seconds": 600
}
```

The `subject_prefix` value is the Okta app's Client ID, which Okta writes into the token's `sub` claim. The `target` names the service account, `workspace_id` names the workspace, and this example uses the `workspace:developer` scope with a 600-second token lifetime. She can enter the values in the Claude Console wizard or send them to the Admin API.